An editor at a gardening magazine fact-checks drafts against several seed-trial reports in PDF form. The in-house tool, built on Claude with Amazon Bedrock, answers his questions, but he still searches each report by hand for the sentence behind every claim.

Claude's citations feature supplies that information. Once the tool's developer adds `"citations": {"enabled": True}` to the `document` dictionary for a PDF, responses include citations content parts, which are structured data returned alongside the ordinary text. They detail where Claude found supporting evidence for each statement: the specific document, the page numbers, and the exact text that influenced the response.

If the tool displays those three details next to each statement, the editor can see which report to open, which page to turn to, and which passage to compare with the draft.